call-review is one of the two skills in the Synthflow plugin for Claude, which connects Claude to the Synthflow AI voice-agent platform. The skill audits an agent's recent calls and looks for four kinds of problem: unresolved outcomes, repetition, dropout and compliance risks. Its focus is on calls that have already taken place, while the plugin's other skill, prompt-review, deals with a prompt before deployment.